A general-purpose agent has no built-in knowledge of a team's particular workflows or the practices of its field. Claude Managed Agents (beta) lets a developer store that material as files once and reuse it, at the expense of a modest amount of context window in each session for every bundle added, since the bundle brings its own instructions and metadata. These reusable, filesystem-based bundles of domain expertise are called skills.